**Q: Does preserved thinking have a dry-run mode for live traffic?**

In effect, yes. Send the preserved-thinking header by itself, leaving the `drop_block`/`error` enforcement field unset, and log the `thinking_mismatch_allowed` entries in the responses. They point to edits of earlier history that invalidate `thinking` blocks, and the model receives what it would have received anyway. Two limits apply. First, it doesn't work where the check is enforced by default (the 5.6 models, Claude Fable 5.2, Claude Mythos 5.2, and Claude Mythos 5.1 on the Claude API, Vertex and Foundry), because those requests still get a 400. Second, the entries are a lower bound on what `drop_block` would remove, so follow up by replaying test conversations with `drop_block` set.